**Incident review exercise: a token issued for the wrong account**

This hypothetical case concerns an authorization server that accepts workload authorization grants, the short-lived JWTs that Anthropic presents on behalf of agents in Claude Managed Agents (beta, by request).

**What happened.** A staging test showed that an agent from customer B received an access token for `acme-prod`, an account that belongs to customer A.

**Finding 1: account ownership was never checked.** Customers on this server can hold several accounts, so each account has an identifier that the customer sets as `aud_tenant`. The verifier looked up the named account and stopped there. A server that uses `aud_tenant` has three duties: refuse any grant without it, confirm that the account belongs to the customer that `iss` identifies, and issue the token for that account.

**Finding 2: the issuer test was a prefix match.** The `iss` claim holds the customer issuer, an Anthropic URL that identifies the organization running the agents. Checking that it starts with `https://identity.anthropic.com/issuers/` belongs to onboarding, done once per customer. At that time you collect the URL through a channel where you can confirm the customer's identity and store it in full with their accounts. At request time, `iss` has to equal a stored URL exactly.

**Finding 3: no caller policy existed.** Even with an exact match, an issuer-only check opens access to all of the customer's agents. Customers should be able to apply a single policy or restrict by `workspace` or `agent_id`, with agents keyed on `iss` plus `sub` and never on `nickname`.

**Action.** No token is issued until all ten checks pass: issuer, signature, `typ`, `aud`, time, `resource`, `aud_tenant`, caller, scope and `jti` replay.